Every test login to a freelancer's invoicing tool fails at the callback. The developer wrote a check that the sign-in's issuer equals `https://auth.claude.com`, reasoning that the browser had just come from there.

In Sign in with Claude (beta), the redirecting host and the issuer are different. The redirect does come from `auth.claude.com`, but the callback's `iss` parameter, which names the issuer of the sign-in, must be exactly `https://identity.anthropic.com/users`. In the raw URL it appears encoded, as `iss=https%3A%2F%2Fidentity.anthropic.com%2Fusers`, so the comparison happens after URL decoding. This Python check runs after the `state` check, with `params` holding the decoded query parameters:

```python
if params.get("iss") != "https://identity.anthropic.com/users":
    raise ValueError("iss does not match")  # redirect to your error page
```

A missing `iss` fails the same test, and the back end stops.